**I marked a repo read-only in our Claude Tag Bundle, so Claude can't write to it from Slack anymore. Correct?**

Not necessarily. Placing a repository in `read_only_repositories` through the Claude Tag API (beta, Claude Enterprise organizations only) settles what that one Bundle grants. In any channel where a different Bundle grants write access to the same GitHub repository, Claude is still able to write to it.

Say your Bundle lists `acme/api` as read-only, while a second Bundle has `acme/api` in `repositories`, its write access list. Claude keeps write access in the channels where the second Bundle applies. Check the write access lists of your other Bundles, including `owner/*` entries that cover a whole GitHub organization.